Preparing an internal briefing for a weather-routing startup, Callum bookmarked one announcement about Claude Fable and assumed it described the whole family. A colleague then asked about a newer version, and the bookmark was for the earlier one.

Each of the two Claude Fable generations has its own announcement page on Claude Platform, and each page also covers the matching Claude Mythos model:

- Claude Fable 5 and Claude Mythos 5: `https://platform.claude.com/docs/en/about-claude/models/introducing-claude-fable-5.md`, which gives capabilities, API changes and availability stages.
- Claude Fable 5.2 and Claude Mythos 5.2: `https://platform.claude.com/docs/en/models/fable-5-2/whats-new-fable-5-2.md`, which gives capabilities, API changes and availability.

The two addresses sit under different paths, so editing the version number in one does not produce the other. Callum links both in his briefing and labels each with its version.